**Q: Every time our Claude translation agent begins a fresh session on the next chapter, it spends ages working out where things stand. Is there an established approach?**

Look at the memory tool's multisession pattern, which walks through a concrete approach for agents on the Claude API whose work spans multiple sessions. The design goal concerns your state artifacts, the records of the work that carry over from one session to the next: build them so that context recovery is fast when a new session starts. For your agent, judge whatever it leaves behind after a chapter by how quickly the next session can get oriented from it. Anthropic's engineering article "Effective harnesses for long-running agents" is related reading.